**Q: Is memory for Claude Managed Agents out yet, and if so, since when and for whom?**

Yes, as a beta. Anthropic's changelog on claude.com announced on April 23, 2026 that memory for Claude Managed Agents was available in public beta. The entry, titled "Memory is now available on Claude Managed Agents", carried a Beta label and listed the account type as API, so the announcement was addressed to API accounts. Memory is the feature that lets an agent built on Claude Managed Agents keep what it learns in one session and use it in the next session.